Mei is a product manager at a software company whose connector lets agents operate its product. Support tickets suggest the tools alone leave people unsure of the best way to use them. She asks what other providers have done about it.

Anthropic reported on April 22, 2026 that it was increasingly common for providers to publish a skill alongside their Model Context Protocol (MCP) server. The server supplies the raw capabilities, and the skill adds an opinionated playbook for using them well, so the agent receives both. Canva, Notion and Sentry, among others, were doing this in Claude at that date. Each listed its skill next to its connector in Anthropic's web directory. Mei could follow that model by writing a skill for her product and publishing it beside her server.